An integration engineer named Tomasz is wiring a detail view into a support tool. The tool already holds the identifier of one thing that came up for review, and clicking it should load that record and nothing more. He first looked for a way to list everything and filter it, and found none.

In the Anthropic Python SDK, the beta resource for compliance review items works by identifier. Tomasz passes the ID that he has to his SDK client, `client`:

```python
item = client.beta.compliance.review.items.retrieve(item_id)
```

Behind that line is GET /v1/compliance/review/items/{item_id}, and the result is a single `BetaComplianceReviewItem`. His search for a listing came up empty for a simple reason: `retrieve` is the sole method on `client.beta.compliance.review.items`. Code that uses this resource needs an `item_id` in hand before it can make the call.